Staff departures at an animation studio trigger a cleanup workflow that closes accounts across tools. An engineer wants to add Claude to it, so that a departing administrator is dropped from the organization automatically. The workflow already reaches the Claude Admin API without a stored key.

That keyless access comes from Workload Identity Federation (WIF): the workflow's signed identity token is exchanged for a federated token, which acts as a service account. A token from a person's own login acts as a user, and the two carry different permissions. A federated token cannot invite admins, change them or remove them from the organization.

The studio has to keep the admin-removal step out of the federated workflow. The workflow remains suited to managing federation issuers and workspace-scoped federation rules, meaning those with `oauth_scope` set to `workspace:developer` or `workspace:inference`.